Querying the enforced settings of two different linked organizations through the Compliance API normally yields an identical list of Compliance Access Keys, because the list covers everything configured for the parent organization. A narrower result appears when the call uses a key for a single organization, which sees that organization's keys alone. The list in question is the `api_keys` array returned by `GET /v1/compliance/organizations/{org_uuid}/settings`.